**Q: Before I let members move Claude Desktop data between machines in Claude for Government, what should I understand about how the exported file is handled? I assumed the service brokers an encrypted transfer.**

It doesn't work that way. With **Export and import between computers** turned on, a member exports a zip file and imports it on the new computer. Know three things before you enable the setting:

- The zip file is not encrypted.
- Members choose where to save it.
- It does not pass through the Claude for Government service.

The file holds data such as chats, Cowork tasks, files, projects, and memory. The setting stays off until an administrator turns it on.